AWS Marketplace is where you accept a private offer from Anthropic for Claude Platform on AWS. During sign-up, the AWS Console looks up whether your organization has such an offer and, if it does, prompts you to accept it there. When you're moving from an existing Anthropic organization and the move involves a private offer, complete sign-up before the offer is accepted. Discounts run from acceptance and aren't retroactive.